**One of the keys in my Claude Managed Agents `web_fetch` URL sources object is null. I take that to mean URLs from that source are blocked. Correct?**

It means the reverse. In the Claude Managed Agents beta API, the `BetaManagedAgentsWebFetchURLSources` object states which sources contribute URLs that the `web_fetch` tool may fetch. A null key indicates that the key was not set, and an unset key allows every URL from that source. Null should therefore be read as permissive, not as a block. The value that stops a source from contributing fetchable URLs is an explicit "none", whose object form is:

```json
{"type": "none"}
```